A developer inherits a nightly shell script that pulls spending and consumption figures for a news-summary service built on Claude. He wants to rewrite it with an SDK and spends an hour hunting for a matching method without finding one.

No such method exists. The script calls `usage_report` and `cost_report`, which are Claude Platform's legacy Usage & Cost Reports endpoints. They are curl-only and are not available in the SDKs, so the script's `curl` calls are the way to use them.

The endpoints and the platforms that offer them are described at `https://platform.claude.com/docs/en/manage-claude/usage-cost-api.md`. If he is rewriting anyway, the Usage and Cost Analytics API, which uses a beta header, has a migration table from the legacy reports at `https://platform.claude.com/docs/en/manage-claude/usage-cost-analytics-api.md`.